**Q: I'm writing the review checklist for a two-model Claude setup. What gets compared at launch, and what should trigger a re-review?**

At launch, run the pairing on your real workload next to two alternatives: the same model at lower effort, and the next model down running by itself. The pairing is worth building only when it beats a single model's full curve of score against spend.

For the re-review trigger, list every model release if the setup uses an advisor, where a smaller executor model consults a stronger one on demand through the advisor tool (beta). A release can move the capability gap between the two models and can also move the ratio of their prices. Both feed into whether the pairing pays, so an earlier verdict may no longer hold.